A developer at a translation agency wrote a small HTTP helper that walks Claude Managed Agents lists by sending `page` and reading `next_page`. He points it at the agency's Message Batches list, and the helper finds no `next_page` to follow.

The Claude API has two cursor schemes, meaning two ways of marking a position in a list. Most Managed Agents (beta) list endpoints use `page` and `next_page`. Message Batches, Models and several Admin API endpoints use a different one:

| Direction | Fields |
|---|---|
| Request takes | `after_id`, `before_id` |
| Response returns | `has_more`, `first_id`, `last_id` |

His helper needs a second mode that works with these fields, and each call should select the mode that fits its endpoint. Only several of the Admin API endpoints are in this group, so he checks each endpoint's reference page for its exact pagination fields.